Claude Opus 5.6 and Claude Opus 5.5 are priced alike on the Claude API, in USD per million tokens (MTok). Base input is $4 / MTok and output is $20 / MTok. For prompt caching, a 5-minute cache write is $5 / MTok, a 1-hour cache write is $8 / MTok, and a cache hit, which reads a cached prompt prefix, is $0.20 / MTok. Each of these rates is lower than the matching rate for Claude Opus 5.